**My copied project shows Empty folder in Claude Desktop. Are my files lost?**

No, they're still in the original folder. In Claude Desktop on third-party (3P), an automatic copy that ran before 5.11492.0 didn't always keep a project's folder. Fix each affected project:

1. On the project's page, click **Add** next to **Folder**, then select **Choose a different folder**. If the menu shows **Choose a folder**, select that first.
2. Pick the original folder.
3. Click the **Folder** row and expand both folders, which can share a name. Click the **x** on the one showing **Empty folder**.

New tasks then work in the original folder. Sessions copied with the project keep using the empty one, so start a new task to work with your files.